Source code and raw file contents stay out of Claude Code's metrics and events under the default settings. That changes for events once a variable like `OTEL_LOG_RAW_API_BODIES` or `OTEL_LOG_TOOL_DETAILS` is set, and trace spans need their own review because they follow a different data path. Nothing reaches your backend until someone explicitly configures the export, which is the opt-in OpenTelemetry feature. Anthropic's operational telemetry is a separate thing from this export.